To stop remote MCP tools from running as background jobs in Code sessions, where Claude ends its turn and resumes by itself once the job is over, an administrator of Claude Desktop on 3P (19.28495.1 or later) edits Claude Code managed settings. Under `env`, give `CLAUDE_CODE_DISABLE_MCP_TASKS` the value `1`. The change carries a risk: the policy from Claude Desktop, sandbox included, can be replaced by new managed settings. Use the procedure that Anthropic gives for adding a key to those settings.